**Q: I'm fairly new to this space. My understanding is that Decagon's Claude-based support agents serve both consumer companies and companies that sell to other businesses. Have I got that right?**

Yes. Anthropic's case study on Decagon says that with Claude, Decagon powers support for both B2B (business-to-business) and B2C (business-to-consumer) companies across multiple industries. It marks out the range with two named examples: Eventbrite, as a consumer platform, and Rippling, as business software. Decagon itself is a customer support software platform that uses Claude to create AI agents, so companies on both sides of that range use it for their own customer support.